A production company has committed to a level of spending with Anthropic, and its producer is drafting a budget for a series of brand films. She wants to know whether the Claude usage inside OpenArt, an AI video agent platform powered by Claude, can draw on that commitment, and what will remain outside it.

OpenArt's linked billing (beta) answers this. It is available when Anthropic bills a customer's Claude Platform organization directly and the customer links that organization in OpenArt. Anthropic then bills for the Claude usage in OpenArt, and the customer can use an existing Anthropic commitment or pay as you go. Two limits belong in her budget. Some credits can't be used, and any subscription that OpenArt charges is billed separately, so it needs a line of its own.